**Approving, rejecting or questioning an expense from Claude**

An expense under review can be approved, rejected, or met with a request for more information. All three actions are available through Claude with the Navan plugin, according to its listing in the Claude marketplace. The same listing presents these expense actions alongside booking and managing travel and analyzing Navan records such as transactions, reimbursements and receipts, so the plugin is described as acting on expenses as well as reporting on them.